**Decision guide: choosing webhook subscriptions for a Managed Agents resource inventory**

An endpoint for Claude Managed Agents receives only the `data.type` values it subscribes to. If you keep a local inventory of resources, pick types by what you need to know.

**To track agents and their versions**, take `agent.created`, `agent.updated`, `agent.archived` and `agent.deleted`. Treat `agent.updated` as a version feed: it announces a newly published version and ignores updates that produce none.

**To track scheduled deployments**, take `deployment.created`, `deployment.updated`, `deployment.paused`, `deployment.unpaused`, `deployment.archived` and `deployment.deleted`. An edited schedule shows up as `deployment.updated`, and a resumed one as `deployment.unpaused`. Expect `deployment.archived` from direct archival and also as a result of agent archival or deletion.

**To track vaults and their credentials**, take the `created`, `archived` and `deleted` types under both `vault.` and `vault_credential.`. Actions on a vault reach its contents with events: vault archival yields `vault_credential.archived`, and vault deletion yields a `vault_credential.deleted` for every credential. Add `vault_credential.refresh_failed` if you use MCP OAuth credentials and want to hear when a refresh fails.

**To track memory stores**, take `memory_store.created`, `memory_store.archived` and `memory_store.deleted`. Creation events come from your own calls and from Anthropic-operated processes that clone one of your stores. A repeat archive emits nothing.

Memory stores cascade differently from vaults. Deleting a store, archived or not, takes its memories and versions with it and sends no per-memory events. Clear all dependent local rows when the single `memory_store.deleted` arrives, and do not try to fetch the store.